Upgrades from classic Claude projects to the new version, in public beta on Team and Enterprise plans, are usually available to the user who created the project. There are exceptions. Shared projects and some projects with scheduled tasks or local folders can't be upgraded. Organizations with custom data retention can't upgrade at launch, and upgrades can't be started in Claude Mobile. Such projects stay on the classic version, and Claude tells the user why.